**Q: I'm importing long documents into Notion over the API. What size limits apply to the text I send?**

Text goes in as rich-text objects, and the notion-api skill (notion plugin, anthropics/claude-tag-plugins) lists four limits for them. Each `text.content` can be at most 2000 characters long. The same 2000-character ceiling applies to each `text.link.url`. An `equation.expression` is shorter, with a maximum of 1000 characters. Finally, a `rich_text` array is capped at 100 items.

A passage of more than 2000 characters therefore does not fit in a single `text.content`, and the 100-item cap bounds how many rich-text objects one array can hold.